**A Syracuse University budget planning officer's use of Claude**

A budget planning officer at Syracuse University told Ryan Elstad, Senior Director and Architect for the university's Data and AI team, that work which used to take hours now took minutes with Claude. As Elstad recounted in Anthropic's case study, he asked, "So did you go home early?" The officer's reply was, "No, I got more work done."